Aisha pushes a branch, then flips to a browser tab every two minutes to see whether CI has finished. Meanwhile she wants to keep talking through a refactor with Claude Code.

The Monitor tool fits this. It lets Claude watch something in the background and react when it changes, and the conversation doesn't pause. Aisha asks Claude to poll the CI job and report when its status changes, then carries on with the refactor.

She could also ask Claude to poll a PR the same way, tail a log file and flag errors as they appear, watch a directory for file changes, track the output of a long-running script, or connect to a WebSocket feed and report each message on arrival.

Each watch has a deadline, 5 minutes by default. On Windows, Monitor is available only with Git Bash installed.